Ravi is piloting Claude for a small research group. The Azure team gave him an API key for their Azure AI Foundry resource, and he has spent ten minutes searching the Admin Console for a place to paste it.

That field does not exist there. Claude Desktop on 3P holds the key in `inferenceFoundryApiKey`, labeled "Azure AI Foundry API key" in the app. It is a string, available since version 1.2581.0, and it carries the API key for Azure AI Foundry inference, but it is not available in the Admin Console. Ravi can instead set it in an MDM profile or the local configuration file, or return it from a bootstrap server. For his pilot he uses the local configuration file, next to `inferenceFoundryResource`, the resource name used to construct the endpoint URL.